**Where text typed into claude.ai and Cowork instruction settings can be read**

Text that someone enters under **Instructions for Claude** in claude.ai, or under **Global instructions** in Cowork, can be retrieved for the current members of one Claude Enterprise organization. No other kind of organization is supported, and the capability is still in beta. The first setting is labeled `conversation_preferences` in the response and the second `cowork_global_instructions`. Holding `read:compliance_org_data` on the Compliance Access Key is not enough: without `read:compliance_user_data`, the answer is 403 Forbidden. The Claude Compliance API call that does this is `GET /v1/compliance/organizations/{org_uuid}/user_preferences`.